A flow chart showing when adverse events reach regulators and oversight groups, such as a Data and Safety Monitoring Board, safety monitoring committee or independent safety monitor, belongs in a trial's MOP (manual of procedures) or SOP (standard operating procedure). That document should also name the staff who complete and sign off on reports and the people notified. The protocol itself describes the reporting procedures and their timeframes, for both adverse events and serious adverse events. This division comes from the FDA clinical protocol template in Anthropic's clinical-trial-protocol skill.